**Is writing out a numbered framework the only way to get Claude to produce a categorized legal summary?**

No. The Claude Cookbook guide "Summarization with Claude" (August 2024) shows two prompting routes to structure. Guided summarization states the framework outright, for instance parties, subject matter, key terms, dates and notable clauses. Multi-shot prompting instead supplies example documents paired with finished summaries.

The guide remarks that the formatted output from its guided prompt could likely be reached through examples too. That is stated as a likelihood, since the guide does not run that exact comparison. Its supporting case is a separate multi-shot run, coded for `claude-sonnet-5-5`, where the summary took on the layout of three sample summaries without being told to.